Hoping for a second opinion with live data, the builder of a fantasy-sports lineup agent expects the smarter model to call her player-stats tool and to pass its full reasoning along to the faster model. Neither happens in testing.

That matches how Claude Platform's advisor tool (beta, header `advisor-tool-2026-03-01`) works. The executor is the model carrying out the task, and the advisor is the higher-intelligence model it consults. The advisor runs under its own system prompt, supplied by Anthropic, and has no tools and no context management. Her system prompt and tool definitions reach it only as quoted parts of the executor's transcript.

Stats that the executor has already fetched do reach the advisor, because earlier tool results are in that transcript. In the other direction, the executor receives only the advice text, delivered in an `advisor_tool_result` block. The advisor's thinking is not passed on.